**Five MCP topics in Claude.ai and the repository that covers them**

Token handling for Model Context Protocol (MCP) servers falls under OAuth and authentication. The way Claude.ai discovers and invokes MCP tools is tool and resource handling. SSE, Streamable HTTP and transport changes make up protocol support, while initialization, reconnection and lifecycle behavior belong to session management. Connecting an MCP server to Claude.ai comes under integrations. These five headings together are the stated coverage of the GitHub repository anthropics/claude-ai-mcp.